Every month, a bicycle repair shop enters its landlord's bill by hand, and nothing marks it as repeating. The owner needs his cash forecast to include it anyway.

Claude's instructions in the cash-flow-snapshot skill, part of Anthropic's Small Business plugin, describe how to find such costs. Claude is to look through accounts payable (AP) entries, the bills that the business owes, for those meeting three conditions: they appear in 3 or more consecutive months, they have the same vendor, and their amounts are similar (±10%). These are treated as recurring fixed costs in the forecast.

The skill also tells Claude to surface the list to the user: "I'm treating these as fixed monthly costs — does that look right?" Its `gotchas.md` file explains that many small and medium businesses don't tag fixed costs consistently.